# The six permission modes of the Claude Agent SDK

A permission mode is a global control over how Claude uses tools in a Claude Agent SDK session. An application picks one when it calls `query()` and may replace it while a streaming session runs. Several modes are defined by how they treat `canUseTool`, the callback an application supplies to decide calls that still need approval.

**`default`** grants nothing on the strength of the mode. A call that needs approval and matches no allow rule is sent to `canUseTool`.

**`dontAsk`** turns prompts into refusals. Calls that would have shown a permission prompt are denied and the callback is never invoked, although a mod you installed can still approve some of them. Most calls matching an allow rule continue to run.

**`acceptEdits`** approves file edits automatically, along with filesystem operations such as `mkdir`, `rm` and `mv`, provided that they stay inside your working directories.

**`bypassPermissions`** lets tools run with no permission prompts and should be used with caution. Two categories are excepted: the actions that no mode auto-approves and, outside a cloud session, custom tools that your application marks `always_ask`.

**`plan`** is the planning mode, in which Claude explores and plans.

**`auto`** hands decisions to a model classifier. It reviews actions such as shell commands and network requests, and for each one that it reviews it either allows or blocks the action. Auto mode is subject to availability.

The mode names are the same strings in the Python SDK, where the option is `permission_mode`, and in the TypeScript SDK, where it is `permissionMode`.